**Q: /tax-prep arguments and defaults? (Anthropic's small-business plugin.)**

The tax-prep skill takes two arguments. `--mode` accepts `quarterly`, `1099` or `both`, and `--year` defaults to the current year. When `--mode` is left out, it is inferred from the date. October through January defaults to `both`, and every other month defaults to `quarterly`. A bare /tax-prep in November therefore infers both the 1099 list and the quarterly estimate, while the same command in May infers the estimate alone. To ask for only the 1099 work, set the mode yourself:

```
/tax-prep --mode 1099
```